Capacity will not separate these five Claude models, as each offers 1M tokens of context and 128K output tokens on the synchronous Messages API. Price will. Per million input and output tokens, the lowest base rates start from $0.10 and $0.50 with Claude Haiku 5.5. Claude Sonnet 5.6 follows at $2 and $10, then Claude Opus 5.6 at $4 and $20, then legacy Claude Opus 4.8 at $5 and $25. The top rates, $8 and $40, belong to Claude Fable 5.2.